Executing an entire investing strategy with simple prompts in plain English, and avoiding the friction of switching apps while doing so, is what one Claude marketplace listing says its users can do. The claim is made for Public Holdings, the connector through which a user's Public investment portfolio becomes available inside Claude.